Inheriting a birdwatching helper from a former colleague, a developer finds this line in the request and wonders whether it still works or must be replaced before the spring release:

```json
{ "type": "web_search_20250305", "name": "web_search" }
```

It is the previous version of the Claude API's server-side web search tool, and it is still available. What it lacks is dynamic filtering, in which Claude writes and executes code to filter search results before they reach the context window, improving accuracy and token efficiency.

The app can therefore keep `web_search_20250305` and search without that filtering. To gain the feature, change the type to `web_search_20260209` or a later version such as `web_search_20260318`, and use a Claude 4.6 or later model, Fable and Mythos included. Filtering then activates automatically, with no beta header.